An `org:admin` access token qualifies for customer-owned storage setup only when the account it belongs to also has the admin role. Customer-owned storage is part of Enterprise Frontier Safeguards (EFS, in beta) and keeps a workspace's Sealed Safety Data in a bucket in your own cloud account. Every Claude Platform Admin API request in the Google Cloud Storage setup uses this token. It is short-lived, so a 401 error on any request is your signal to get a new token.